Comparing `state` directly to `true` or to the string `"enabled"` misreads an organization's Compliance Settings, because the value is nested inside an object under `type`. The same shape applies to `access_transparency`, a field that is present only with the `anthropic-beta: efs-2026-10-01` header and only where Access Transparency is available to the organization:

```json
{"state": {"type": "enabled"}, "type": "compliance_settings", "access_transparency": {"type": "disabled"}}
```

That body is an example 200 response of Get Compliance Settings (`GET /v1/organizations/compliance_settings`), a beta endpoint of the Claude API.